# Troubleshooting the Claude Code self-hosted runner: startup and identification

These entries apply to self-hosted environments, in public beta on Team and Enterprise plans. The runner is the process that executes Claude Code cloud sessions on your hosts, and an optional orchestrator starts runners as sessions queue.

## The runner exits with `cannot create or write to base directory`

The base directory stores repository checkouts and per-session working directories. The runner tries to create it at startup and stops when it can't create or write to it. Grant write access to the path or its parent, or change `--base-dir` (`SELF_HOSTED_RUNNER_BASE_DIR`) from the default `/workspace`. Apply any new value to every runner in the environment. Versions before v2.1.225 created the directory when the first session started, so on those the same problem shows up as failed sessions.

## The runner exits at startup on Windows

Windows isn't a supported runner host. It has no default base directory, so the runner exits unless the flag or variable is set. The runner and orchestrator run on Linux or macOS.

## Metrics mention a `pool`

Metric series and a few API fields still call an environment a `pool`. The `pool_id` field, shaped like `ccpool_...`, is your environment ID. Flags and variables use `environment`, though their deprecated `pool` spellings still work.

## Hostnames make runners hard to tell apart

A runner registers with a label that defaults to the host's hostname, and it reports the same value as `client_label` on the `claude_code_self_hosted_runner_info` metric. On Claude Code v2.1.248 or later, set your own with `--client-label <label>` or `SELF_HOSTED_RUNNER_CLIENT_LABEL`.

## You aren't sure your version has a flag

Run `claude self-hosted-runner --help`, the authoritative list for the installed version.